When a bot built on the Zoom Meeting SDK for Linux calls `Join()` and `onMeetingStatusChanged()` never fires, the Zoom plugin's Linux transcription bot guide treats it as a "Callbacks Not Firing" issue. The remedy is two calls from `<glib.h>`: `g_main_loop_new(NULL, FALSE)` builds a `GMainLoop`, and `g_main_loop_run(loop)` runs it, blocking until quit.

```cpp
#include <glib.h>

GMainLoop* loop = g_main_loop_new(NULL, FALSE);
g_main_loop_run(loop);  // Blocks until quit
```

What these lines add is a GLib main loop, which the guide says the SDK's callbacks need in order to work.